**I'm an Owner on our Claude Team plan and I've looked everywhere for the US-only inference toggle. A friend at another company says hers is right there. What am I missing?**

Your plan type explains it. US-only inference, the setting that keeps Claude's response generation on servers in the United States, is offered only on usage-based Claude Enterprise plans. Organizations on a Team plan don't get the setting, so it won't show up for you even though you're an Owner.

Being on Enterprise isn't sufficient in every case either. An organization on a legacy seat-based Enterprise plan won't see the setting. The plan has to be both Enterprise and usage-based.